Ten minutes before a rollout meeting, IT administrator Helen finds that the Claude Tag settings at `claude.ai/admin-settings/claude-tag` won't show their list. The tab says "Couldn't load Claude's access. Try again." The same failure on the **Slack** page or a workspace or channel page reads "Couldn't load Slack scopes. Reload the page to try again." Both mean a request to Claude's backend failed, and her configuration is intact.

Helen works through three steps:

1. Reload the page, or select **Retry**. This usually works, and the page's settings or the tab's list render.
2. If the error persists across reloads, check `status.anthropic.com` for an active incident and try again in a few minutes.
3. If it continues with no incident posted, contact Anthropic support at `support.claude.com` and include the time it occurred.